**Why key rotation can't run entirely through code**

Rotating a Claude API key means issuing a replacement and retiring the old one. The replacement has to be generated in the Claude Console, since that is where API keys are created. The remaining work can be scripted: looking up existing keys, giving one a clearer name, or changing the old key's status. Those read, rename, and status operations are the full extent of what the Admin API does with API keys, and it offers no way to create one.